Before approving an upgrade, the finance lead at a language-learning company asks what lesson generation will cost each month on Claude Haiku 5.5. The developer has a spreadsheet of prompt sizes measured on Claude Haiku 4.5 and plans to multiply them by the new rates.

That shortcut would give a wrong estimate, because the old counts don't carry over. The same input text produces approximately 30 percent more tokens on Claude Haiku 5.5, and the exact increase depends on the content, so a flat multiplier isn't precise either. He should run the real prompts through token counting again with `model` set to `claude-haiku-5-5`.

The prices need replacing too. Cost estimates should be recomputed from Claude Haiku 5.5's counts and Claude Haiku 5.5's prices, including its higher prices for long prompts, which matter for lessons built from lengthy reading passages.